Clicking on select menus such as permission prompts, `/model` and `/config` became possible in Claude Code's fullscreen mode with release 2.1.187 on June 23, 2026. Someone who wants the wheel to keep scrolling in fullscreen mode while clicks, drags and hovers are ignored got a switch for that in release 2.1.195, dated June 26, 2026. The switch is the environment variable `CLAUDE_CODE_DISABLE_MOUSE_CLICKS`.